Whenever a producer at a podcast network complains about Claude in a Slack channel, the network's developer wipes the channel from Claude and starts over. Producers then object that Claude has forgotten months of show context.

The Claude Tag API, in beta for Claude Enterprise organizations only, has a different action for each kind of complaint. When the settings are the problem but the history matters, a channel reset clears the settings and keeps the sessions and memory (what Claude keeps about the channel between sessions). When the producer wants Claude out of the channel, changing the channel's settings to turn Claude off is the right step.

Removal, which can't be undone, suits two cases: retiring a channel that used Claude, such as one for a show that has ended, or no longer needing the channel's sessions or memory.